A sales-call analysis vendor offers Enterprise Frontier Safeguards (EFS) to its customers on Claude Platform. A new customer signs up who doesn't qualify for EFS, and the quickest idea on the team is to send that customer's requests through the workspace everyone else uses.

The platform expects a second workspace, created before the vendor starts serving that customer. In it, EFS is off and Human Review is on, meaning that an Anthropic team reviews what safety monitoring finds.

Storage needs attention there as well. Some models require 30-day data retention, and in this workspace those models need the **Anthropic managed** card, which is how the Claude Console presents storage operated by Anthropic. This setup step is optional overall and matters once the vendor takes on customers who aren't eligible for EFS.